# Worked Example: What `startRecordingWithFallback` Does When Raw Recording Is Refused

The Meeting SDK Bot (Linux) guide in the Zoom plugin gives its bot three ways to record, all reached through `IMeetingRecordingController`. They are tried in a fixed order: raw, local, cloud.

```cpp
void startRecordingWithFallback() {
    IMeetingRecordingController* ctrl = 
        meetingService->GetMeetingRecordingController();
    
    if (ctrl->CanStartRawRecording() == SDKERR_SUCCESS) {
        SDKError err = ctrl->StartRawRecording();
        if (err == SDKERR_SUCCESS) {
            cout << "[RECORDING] Using raw recording" << endl;
            return;
        }
    }
    
    if (ctrl->CanStartRecording(true) == SDKERR_SUCCESS) {
        SDKError err = ctrl->StartRecording(
            chrono::system_clock::now(),
            "/tmp/bot_recording.mp4"
        );
        if (err == SDKERR_SUCCESS) {
            cout << "[RECORDING] Using local recording" << endl;
            return;
        }
    }
    
    if (ctrl->CanStartCloudRecording() == SDKERR_SUCCESS) {
        SDKError err = ctrl->StartCloudRecording();
        if (err == SDKERR_SUCCESS) {
            cout << "[RECORDING] Using cloud recording" << endl;
            return;
        }
    }
    
    cerr << "[RECORDING] All recording methods failed" << endl;
}
```

Suppose `CanStartRawRecording()` returns an error. `StartRawRecording()` is never called, and execution moves to the local block. Now suppose `CanStartRecording(true)` returns `SDKERR_SUCCESS` but `StartRecording()`, which receives a timestamp and a local file path, fails. The function does not return, so it reaches the cloud block. There `CanStartCloudRecording()` and `StartCloudRecording()` both succeed, the bot logs that it is using cloud recording, and the function exits. Had either cloud call failed, the last line would have printed "All recording methods failed".

Every block follows the same two-part pattern: a capability check that must equal `SDKERR_SUCCESS`, then a start call that must also succeed.

Cloud recording comes last here because the function prefers raw recording, which gives the bot its own PCM audio and YUV video. For a project whose desired output is Zoom-hosted MP4, M4A or transcript files, the guide recommends its separate cloud recording path from the outset.